**Worked Example: An Operations Team Builds Its Own Tools in Major**

This hypothetical example follows an operations team through the capabilities that Major's Claude Marketplace listing describes. Major is presented there as a governed platform on which anyone at a company can build, ship, and run internal apps, workflows, and AI agents. Operations teams are among its named users, along with finance and go-to-market teams, and IT stays in control.

Suppose the team has three problems.

**Scattered numbers.** The figures the team watches sit in a database and in several SaaS (software-as-a-service) tools. A team member describes the dashboard she wants. According to the listing, Major builds a dashboard from such a description and draws live data from those databases and SaaS tools into one shareable view.

**A chore that repeats.** Someone performs the same process by hand again and again. The listing's answer is to turn that manual process into a workflow or an agent, which runs on a schedule and works the same way every time.

**A missing tool.** Requests need sign-off, and the team has no app for handling them. An approval flow is one of the internal apps the listing names, together with trackers and portals. A team member builds it by chatting, and the listing says this happens without waiting on engineering.

By the end, the team has a dashboard, a scheduled workflow or agent, and an approval flow, each built by its own members on a platform that IT governs.